Server-side fallback, the Claude API beta (`server-side-fallback-2026-07-01`) that retries a request on another model after a safety classifier refusal, can turn one request into several attempts. An attempt is a run of the request on one model. Billing works at the level of the attempt, and the response reports the billing for each one. When `fallbacks` holds a list, it has 1–3 entries, each entry gets one attempt, and the entries run in order.